Enterprise Frontier Safeguards (EFS) keeps retained prompts and responses in storage that the customer controls. It can be offered by a platform, which is a company that serves Claude to its own customers through Amazon Bedrock. Those customers are called end customers. A platform can extend EFS to its end customers on Amazon Bedrock only for the models that EFS covers.